**Higher advisor bills with unchanged advice**

If a Claude agent's advisor-side prompt cache keeps missing while the guidance stays as good as before, cleared thinking is a likely cause. Removing earlier thinking shifts what the advisor model is shown each turn. Claude Haiku 4.5 does this by default when thinking is on, using `keep: {type: "thinking_turns", value: 1}`. The fix is `clear_thinking` with `keep: "all"`. Its context editing sibling, `clear_tool_uses`, has a separate limitation: it is not fully compatible with blocks from the beta advisor tool (`advisor_20260301`).